Facing complaints about stopped skills, an administrator named Olek switched off the security check for an afternoon and expected everything to start working. The stopped skills stayed stopped, except for one that a user had uploaded again.

That is how skill scanning behaves in Claude Desktop on third-party (3P). Turning scanning off doesn't unblock a skill or plugin. While scanning is off, however, a user who uploads a **Blocked** or **Not reviewed** skill or plugin again, or edits such a skill, can use it, because the app no longer scans it. **Blocked** means that a version failed its scan, and **Not reviewed** means that the scan produced no result.

Olek's pause therefore let unscanned content in. To allow one specific blocked item in Claude Desktop 20.24353.0 or later, he can read its files and add its fingerprint to `skillScanningAllowedFingerprints`, if its page has the **Copy fingerprint for your admin** button.